Zendesk, Intercom, Salesforce, Gong, the App Store, Google Play, G2 and Qualtrics are eight of the 50+ feedback sources that one Claude marketplace listing says its product pulls together. That product is Enterpret, which connects to Claude for analyzing customer feedback. The 50+ figure is the listing's own claim, and the eight names are given as examples.